# Timeline of an environment key, from day 0 to day 365

On a self-hosted Claude Managed Agents server, workers run the agent's built-in tools for an environment. Workers that you run yourself are configured with an environment key. This timeline follows one key used for a local experiment.

**Before day 0.** Decide whether you need a key at all. The quickstart stack and the Helm charts each create an environment and run its workers, and if those are enough, no worker setup remains. Otherwise you run workers as for self-hosted sandboxes, with `ant beta:worker` commands or SDK workers. Webhook-triggered workers aren't an option, since the server sends no webhooks.

**Day 0, creation.** From the top of the release archive, the admin CLI creates the environment and its key. The Claude Console isn't used for this. The address shown suits workers on the quickstart machine.

```bash
echo "$ANTHROPIC_API_KEY" | ./cma-server-admin bootstrap \
  -base-url http://127.0.0.1:8400 -name my-env -key-file -
```

**Day 0, storage.** The output is your only view of the key. Copy the `sk-ant-oat01-...` value, the `etok_...` ID and the expiry into a secret manager.

**Day 0, first use.** Open a new shell in which `ANTHROPIC_API_KEY` isn't set, and run the three printed lines:

```text
export ANTHROPIC_BASE_URL='http://127.0.0.1:8400'
export ANTHROPIC_ENVIRONMENT_ID='env_...'
export ANTHROPIC_ENVIRONMENT_KEY='sk-ant-oat01-...'
```

The new shell keeps the server API key out of the worker's variables. It doesn't limit what the agent's commands can read, which is everything you can, including the keys in `.env` on the quickstart machine. A disposable machine is the better host.

**Before day 365.** Replace the key.

**After 365 days.** The original key no longer works.